In a Messages API request, `type` is the one field of the code execution tool definition that changes when an application moves among the current versions: `code_execution_20250825`, `code_execution_20260120` and `code_execution_20260521`. The code execution tool is Claude's sandbox for Bash commands and file operations. All three versions return the same documented response blocks. In this Python SDK call, editing the `type` string selects another version:

```python
client = anthropic.Anthropic()

response = client.messages.create(
    model="claude-opus-5-6",
    max_tokens=4096,
    messages=[{"role": "user", "content": "Compute the square of 4817 with a script"}],
    tools=[{"type": "code_execution_20260120", "name": "code_execution"}],
)
```